A ski resort operator began screening Claude requests early on. Its developer has just added authentication to the screening service, and now real traffic from Anthropic shows up with no signature at all.

The resort falls under the one exception in Inference hooks, a Claude Enterprise feature where Anthropic calls the organization's AI security server for verdicts. An organization that enabled Inference hooks before a signing secret was required keeps sending unsigned requests until its administrator generates one. The developer should ask for that secret, accept unsigned requests only until the administrator confirms that it exists, and reject them from then on.

Everyone else rejects unsigned requests from the start, because enabling Inference hooks requires a secret. Once the secret exists, every request is signed. The connection test needs no exemption, since setup generates the secret before the first test.